Aiko has set up a place for her tea shop's assistant to keep each customer's flavor notes, but the agent in her test conversation cannot see it. In Claude Managed Agents (public beta), a memory store, the persistent set of files she created, reaches an agent only when it is attached to the session. Attachment is an entry in the `resources` list passed to `client.beta.sessions.create` in the Anthropic Python SDK:

```python
{
    "type": "memory_store",
    "memory_store_id": store.id,
    "access": "read_write",
    "instructions": "This customer's personal preferences.",
}
```

`store` is the memory store she created earlier. The `access` field takes `"read_write"` or `"read_only"`, and Aiko picks `"read_write"` because the agent should add notes as it learns. Once attached, the store appears as a directory at `/mnt/memory/{store-name}`. The API may change before general availability.